**Wording a log line for a halted run**

A log line reading "cancelled by the agent" may be wrong for a halted workflow run, the execution of a multi-agent program in the Claude Managed Agents beta. Archiving the session gives the same result as a stop by the agent, the ending event doesn't distinguish them, and client code shouldn't assume there are only these two causes. Neutral wording such as "run stopped" fits the result in question:

```json
{"type": "stopped"}
```